A quality engineer wants sensor readings lined up against inspection results around a failed batch. During setup of Claude for Manufacturing, nobody could say which timezone the sensor export uses, and its timestamps carry no offset or zone suffix. Setup finished anyway, so he assumes the data is ready.

For this purpose it isn't. The plugin calls such bare timestamps "naive," and they cannot be safely compared to anything until the zone is declared. A naive source with no declared zone is effectively blocking downstream, though not during onboarding. Setup completes, but under the plugin's shared `absent-is-not-zero.md` rule, any skill asked to correlate that source is told to refuse and report the alignment gap instead of producing a correlation nobody can trust. Once someone declares the export's timezone, the gap closes, because a naive source with a declared zone is workable.